**What would an attacker need in order to pose as our MCP tunnel proxy?**

I'm threat modeling a Claude Enterprise MCP tunnel. I'd assumed certificate verification rules out impersonation.

**Answer:** The TLS session between Anthropic and your proxy doesn't stop an impersonator who has the right credentials. Any of these three sets lets an attacker run a proxy that Anthropic trusts and read your requests, including OAuth tokens:

- **Connect token plus setup token:** The pair allows the attacker to add their own certificate authority (CA).
- **Connect token plus a private key:** Either your CA's key or your server certificate's key works.
- **An Owner's account:** An Owner or Primary Owner can create both tokens, so that person's claude.ai session is sufficient by itself.

The connect token is the credential that authenticates the tunnel client's outbound connection.